A proposed detector should add something new and rely on a table that can be obtained. Anthropic's anthropics/healthcare fraud-detection skill tests the first point by comparing the candidate with the `scripts/dNN-*.js` headers for D1-D22, its 22 existing detectors. The second point is met in either of two ways: the cited table is already in reference.duckdb, or REFERENCE-DATA.md explains where to fetch it. PROPOSE-DETECTORS.md names these tests non-duplication and reference availability.